The "Capture Intent" step of the `skill-creator` skill, found in the anthropics/claude-plugins-official repository, establishes the user's intent for a new skill through four questions:

1. What should this skill enable Claude to do?
2. When should this skill trigger? (what user phrases/contexts)
3. What's the expected output format?
4. Should we set up test cases to verify the skill works?

These come at the start of creating a skill, ahead of interviewing the user further and writing the SKILL.md.